**Q: So `slack_channel_id` on `anthropic_beta_claude_tag_bundle_target` is just the channel ID that Slack uses, yes? I was going to compare it against Slack's value directly.**

It isn't Slack's value. In this data source of the Anthropic Terraform provider (`anthropics/anthropic`), `slack_channel_id` is the channel object's `id`, not Slack's `channel_id`. It is a read-only String that identifies the Slack channel the Bundle is attached to, and it starts with `slch_`.

The prefix also separates it from the other identifiers on the data source. The Bundle's identifier starts with `capp_`, the Slack workspace's identifier starts with `slws_`, and the Bundle Target's identifier, which names the attachment itself and is never the identifier of the channel or workspace, starts with `btgt_`.